The Agility CMS MCP server lets AI assistants upload, browse and remove media in a user's Agility instances, according to its Claude marketplace listing. Its media tools include `initialize_media_upload`, `list_media` and `delete_media`. The listing also states a general rule for destructive actions on this server: deletes require typing DELETE. The three tools are part of a set that the listing counts at 27.